**Create in AWS** is the step of the Claude Console's **Connect storage** dialog that supplies the setup file for customer-owned storage on Amazon S3, part of Enterprise Frontier Safeguards (in beta). The step also gives the commands that run the file, with your values already filled in. Save both the file and the commands, because the Console stops showing them after **Test setup**, the dialog's check of your setup, passes. When a colleague runs the file in AWS, send that person the file and commands, then click **Test setup** after they finish.